**Scenario: a Go command-line tool that fails fast, except for one call**

A developer is building a terminal tool on the Anthropic Go SDK and wants errors shown at once. The SDK's default works against that: it retries certain errors up to two times, for three attempts in total. On most methods, such as `client.Messages.New()`, those errors are connection errors, timeouts, 408 Request Timeout, 409 Conflict, 429 Too Many Requests and 5xx server errors. Some create methods, such as `client.Beta.Agents.New()`, are retried in fewer cases.

`option.WithMaxRetries()` changes the count. Passed to the client with `0`, it disables retries for all requests:

```go
client := anthropic.NewClient(
	option.WithMaxRetries(0), // default is 2
)
```

One command in the tool runs unattended and should be more persistent. The same option, passed after the parameters, overrides the client's setting for that request alone:

```go
_, err := client.Messages.New(
	context.TODO(),
	anthropic.MessageNewParams{
		MaxTokens: 1024,
		Messages: []anthropic.MessageParam{
			anthropic.NewUserMessage(anthropic.NewTextBlock("Summarize today's build log.")),
		},
		Model: anthropic.ModelClaudeOpus5_6,
	},
	option.WithMaxRetries(5),
)
if err != nil {
	var apierr *anthropic.Error
	if errors.As(err, &apierr) {
		println("Request ID:", apierr.RequestID)
		println(string(apierr.DumpResponse(true)))
	}
	panic(err.Error())
}
```

The error block uses `errors.As` to extract `*anthropic.Error`, the type returned when the Claude API sends a non-success status. It prints the request ID and the serialized HTTP response, and `apierr.DumpRequest(true)` would print the serialized request in the same way. The final `err.Error()` string contains the status code and any request ID when the failure is an error status.